The brand protection answers gathered by the cold-start-interview skill in Anthropic's ip-legal plugin (claude-for-legal repository) feed two other parts of the plugin: infringement triage and the portfolio renewal watcher. According to the skill, listing a mark as watched changes how it is treated. Watched marks get active monitoring, while unwatched marks wait for reactive review.